**Q: So if I want a literature search or a multi-day investigation of a math question, math-olympiad's deep mode is the wrong tool?**

Correct. The math-olympiad skill in the anthropics/claude-plugins-official repository lists what deep mode is not: open-ended exploration, literature search, looking up solutions and multi-day investigation. It assigns those activities to a different workflow, called `math-research`. Deep mode, the single-agent fallback used when the tight-budget workflow abstains, keeps the same job as the standard run. In the skill's words, it is still "solve THIS problem yourself", and the skill adds that this is "just without the clock." The agent has unlimited time, but it is working on the one competition problem it was given and has to produce the solution on its own.